Someone who had no part in building a comp, short for comparable company analysis, should be able to read it immediately. The route to that result begins with headers that force strategic thinking about what matters; clean data goes in next, transparent formulas follow, and statistics emerge automatically. "Build the right structure first, then let the data tell the story" is the motto for this approach in the comps-analysis skill from Anthropic's anthropics/financial-services repository.